**Q: Does a long-running Managed Agents session ever refresh its repository skills, or are they fixed at launch?**

The scan happens only at launch. Claude Managed Agents (beta) scans the mounted GitHub repository's root `.claude/skills` directory a single time, when the session starts. Commits pushed while the session is running are not picked up, whether they add a new skill or edit an existing `SKILL.md`. To give the agent the updated skills, start a new session that mounts the repository. The new session's scan follows the checked-out state: the `checkout` branch or commit if the resource sets one, and otherwise the default branch.